**Q: If Claude Security's config audit turns up something exploitable in software that's already deployed, who tells the maintainers?**

The user does. Under the Configuration Interaction Audit, stage 3 of the attack-surface-analysis skill in the Claude Security plugin for Claude Code, Claude is instructed to flag an exploitable-looking combination immediately, treat its details as sensitive, and leave all reporting to the user, coordinated disclosure included. If Claude is about to contact upstream, file a report or publish anything externally, the instruction is to stop because those actions belong to the user. The audit's completion checklist also requires that no network access occurred and that nothing was published, reported or sent to anyone on the user's behalf.